First place on Alibaba's global HS classification benchmark in trade compliance went to a team of just two people building on Claude, according to a Code w/ Claude 2026 session description. The session that reports this #1 result is Federation's talk, "The 1% problem: How domain expertise + Claude let a 2-person team hit #1 on a global classification benchmark", presented by the company's CEO and founder.